**How are Claude's progress updates counted in usage?**

*They arrive as `thinking` blocks, so I assumed they land in `thinking_tokens` and that only the visible sentence counts.*

Neither is right. On supported models such as Claude Opus 5.6, a progress update (beta on the Claude API) is a note Claude writes before a tool call, and the text you receive is only a summary of it. The note counts toward `usage.output_tokens` at its full length, not at the length of that summary. It is also excluded from `thinking_tokens`, despite its block type.

When you reconcile usage, counting the tokens in the displayed update text won't tell you what the note contributed to `usage.output_tokens`.